An open-source maintainer has spent hours working with Claude Code and now faces a large change. He has read every changed line and still is not sure how the program will behave. Anthropic's Thariq Shihipar reports the same experience in "A field guide to Claude Fable 5: Finding your unknowns" (July 6, 2026). After a long working session, he says, Claude might have accomplished much more than he realized. Reading the code diffs gives him only a light understanding, since much of the behavior depends on existing code paths. His remedy is to have Claude give him plenty of context about the change and then quiz him on it. He holds himself to a strict rule: "I only merge after I pass the quiz perfectly."